**One family per leading option (commerce-agents)**

"One family per leading option" is the pattern Anthropic's commerce-agents backends guide gives for variant matrices too large for `max_fenced_chars`, the cap (12,000 characters by default) on the fenced result that returns a family's variants. Instead of a single family holding every combination, the backend serves a separate family for each value of the first option. The guide's example is a shoe in eight colors and fourteen sizes, which becomes eight families of fourteen.